**Project folder or home folder for a saved Claude Code workflow? And which wins if the names match?**

Choose by who needs the dynamic workflow (a script that orchestrates many subagents). Saving to `.claude/workflows/` in your project shares it with everyone who clones the repo. Saving to `~/.claude/workflows/` makes it available in every project but visible only to you. If you've set `CLAUDE_CONFIG_DIR`, the personal location becomes the `workflows/` directory under that path, and the save dialog shows the resolved path.

When a project workflow and a personal workflow have the same name, the project one runs. From either place, you invoke the workflow as `/<name>`.